Three kinds of settings can take the place of a Claude Desktop policy in an SSH remote session and let it run although `sshHostSandboxUnavailable` is `refuse`. Server-managed or gateway settings can do so on any host, whether it has no managed settings or has ones that merge. A policy helper's settings always do. The host's own Claude Code managed settings do unless they set `parentSettingsBehavior` to `"merge"`. In the last two cases, refusal takes effect only when the host's settings turn on a sandbox.